Priyanka, a backend developer, sees that she has used 92% of her allowance and asks her platform team whether that number can be trusted. Could she be cut off at some different, hidden figure?

The number comes from the Claude apps gateway itself. For a developer who has a spend cap, the gateway adds `anthropic-ratelimit-unified-*` headers to each successful `/v1/messages` response. Claude Code reads its usage warnings and the cap percentage from those headers. The spend shown to Priyanka is the gateway's own estimate, and it is the same figure the gateway enforces the cap with, so the display and the block rest on one number.

Two limits apply. The estimate isn't the invoice, so billing is reconciled against the provider's usage reporting. Also, when the gateway's Postgres store is unreachable and the spend check fails open, responses omit these headers.